**Joining UGC segments with zero quality loss**

Zero quality loss is possible when the final talking-avatar video is assembled, because every segment has identical parameters (1080×1920, 24fps, H.264, AAC) and only needs muxing. The exception is a clip forced to another resolution, for instance a credit-shortage 720p fallback, which calls for the `concat` filter and a re-encode. For matching clips, the quickdesign plugin's UGC video pipeline allows an ffmpeg fallback that reads a file list:

```bash
ffmpeg -y -f concat -safe 0 -i /tmp/concat.txt -c copy <final.mp4>
```

Its main tool is the QuickDesign CLI's `concat` command:

```bash
quickdesign video concat <seg1.mp4> <seg2.mp4> <segN.mp4> -o <final.mp4>
```